Suppose some of your customers use a promptable offering built on Claude and aren't eligible for Enterprise Frontier Safeguards (EFS). EFS isn't available to them through that offering, since promptable offerings extend it to eligible end customers alone. Serving these other end customers remains allowed. What applies to them instead is standard data retention and human review.